The Schwab Advisor Services connector, which connects Schwab Advisor Center® information to Claude on a read-only basis, carries a warning about accuracy in its Claude marketplace listing. It states: "AI-generated outputs may be inaccurate or incomplete. You are solely responsible for reviewing and verifying all responses and information." The advisor using the connector therefore holds the whole duty of checking what comes back.